At an agricultural software company, an agronomist emails a revised set of AI instructions to a developer, a product manager pastes an older copy into a chat thread, and a tester checks a third version from a document. Nobody knows which is current.

Anthropic described this pattern when it introduced shareable prompts in the Anthropic Console. Developers, domain experts, product managers and QA specialists often need to collaborate on prompts to get optimal results. Previously, Anthropic said, teams resorted to copying and pasting prompts between documents or chat applications, which led to version control issues and knowledge silos.

Shareable prompts let these people collaborate directly in the Anthropic Console. The agronomist, developer, product manager and tester can access and work on a shared library of prompts instead of passing copies around.